**PHP SDK exception classes for the Claude API**

The Claude API PHP SDK places these classes in `Anthropic\Core\Exceptions\*`:

| Class | Thrown for |
|---|---|
| `BadRequestException` | HTTP 400 |
| `AuthenticationException` | HTTP 401 |
| `PermissionDeniedException` | HTTP 403 |
| `NotFoundException` | HTTP 404 |
| `UnprocessableEntityException` | HTTP 422 |
| `RateLimitException` | HTTP 429 |
| `InternalServerException` | HTTP 500 and above |
| `APIConnectionException` | network failure |

The two base classes are `APIStatusException` and `APIException`.